**Onboarding memo: maintaining our Claude Opus 5 data-analysis assistant**

Welcome to the team. The assistant answers analysts' questions, runs tools and saves a Markdown write-up for each job. Four choices in its setup follow from how Claude Opus 5 behaves, and this memo explains them before anyone reverts one.

The write-up has its own length rule because files that Claude Opus 5 writes to disk are often longer than on prior models, a tendency separate from how much it says in conversation. The prompt carries this line:

```text
Match the length of written documents to what the task needs: cover the substance, but do not pad with filler sections, redundant summaries, or boilerplate.
```

Scope is constrained because most requests are narrow, and Claude Opus 5 can add unrequested steps or decide for itself what the task should be. The prompt tells it to finish the whole job at the intended scope, make routine judgment calls itself, and ask only when different readings would produce materially different work. When it thinks a request is mistaken or sees a better approach, it is told to spend one sentence saying so and then do what was asked.

Correction narration is limited as well. Claude Opus 5 announces fixes to its earlier statements more than prior models do, which can be unwelcome in a user-facing product like this one. The prompt asks it to correct a statement only when the error would change the user's code, conclusions or decisions, to do so plainly and briefly, and to fix slips that change nothing without noting them.

Finally, the harness has no separate verification stage. That legacy scaffolding was removed because Claude Opus 5 verifies its work unprompted, and dropping such steps reduces wasted tokens with no loss in quality.